**Q: Different exchanges want different keys. How does the TRES plugin find out which ones, and what name do I pass for the exchange?**

In step EX-2, the `tres-wallets-upload` skill of the TRES Finance plugin for Claude Code fetches the credential fields after the user has selected an exchange. It uses this GraphQL query on the TRES MCP server:

```graphql
query ExchangeRequiredFields {
  exchangeRequiredFields {
    requiredFields(exchangeName: "<exchange_id_lowercase>") {
      name
      type
      description
      mapping
    }
  }
}
```

The value for `exchangeName` is the exchange's `id` in lowercase, for example `binance_exchange`. That `id` comes from the `allValidatedExchanges` list, which returns it next to `displayName`. If `exchangeRequiredFields` returns nothing, the skill tells Claude to say the exchange may need manual setup and to link to the integration guide.